Before handing a prototype agent to a colleague, Rafael, a teacher who builds tools for his school's science department, tries to blank it out so she can start clean. His plan includes emptying the agent's label and its model choice.

Those two fields cannot be emptied. On the beta Update Agent endpoint of Claude Managed Agents on Amazon Bedrock (`POST /anthropic/v1/agents/{agent_id}`), neither `name` nor `model` can be cleared, and each keeps its value when the request omits it. `name`, the human-readable name, must be non-empty and between 1 and 256 characters. `model` is a full replacement and takes an inference profile ID such as `us.anthropic.claude-sonnet-5-5`.

Rafael can give the agent a placeholder name and leave the model as it is:

```json
{"name": "Science Department Template"}
```